**A conversation between two architects about EFS on Agent Platform**

Mira had been asked to scope Enterprise Frontier Safeguards (EFS), a beta feature, for Claude on Google Cloud's Agent Platform, and she brought her questions to Tomas.

"How do we get access?" she asked.

"Through our Anthropic account team, which also sends the setup guide," Tomas said. "A company with no account team contacts Anthropic's sales team. If data retention or data sharing is on for any Claude model in our projects, we tell them that first."

"What does the guide contain?"

"The full steps for setting keys and buckets, how to meet the requirements of the beta data controls API, and how to opt a project in. It also lists the endpoints and models that EFS covers. Anything absent from that list is uncovered."

"Our nightly job uses batch prediction."

"EFS doesn't cover batch prediction. For supported models and enrollment steps, Google's EFS documentation is the place to look."

Mira mentioned that she had read about Transcripts and Safety Cases. Tomas explained that the other EFS pages describe the Claude Console, so a customer on Agent Platform asks the account team about those two topics, and about storage and keys.

"Do contracts affect eligibility?"

"Business Associate Agreements do. Having a BAA with Anthropic makes EFS currently unavailable to the organization on this platform. Having one with the cloud provider still doesn't allow protected health information, or PHI, in EFS traffic."